**Cost tracking: can I record refused Claude streams as zero?**

We throw away the partial text whenever a safety classifier stops a streamed response, so I've been leaving those requests out of our spend report.

**Answer:** Put them back in. When a refusal comes partway through a Claude API stream, you are billed for the input and for the output generated up to that point, even though your app discards the text. In a Messages API stream, the `message_delta` event that reports `stop_reason` `"refusal"` also includes usage, for example `"usage":{"output_tokens":18}`. This rule covers refusals that happen partway through. A refusal that comes before any output is a separate case, covered by Anthropic's refusals and fallback pricing.